Instructions from a friend sent the administrator of a film production company into the Claude Console to register an Azure key, but her company uses Claude Enterprise, where the setting lives in claude.ai. An Owner or Primary Owner adds the customer-managed encryption key (CMEK) from **Organization settings**, on the **Data and privacy** page, under **Encryption keys**.

She clicks **Add key**, enters a **Display name** and selects **Azure Key Vault**. Before moving on she ticks the checkbox confirming that she has read the CMEK documentation, then clicks **Continue** to reach the form for the vault URI, key name and tenant ID. She should proceed only when sure: the organization gets one key, adding it can't be undone, and it turns off or changes some features for every user.